**Vercel Sandbox deployment of a Claude Agent SDK agent**

Vercel Sandbox can host the Python Claude Agent SDK research agent from the Claude Cookbook notebook "Hosting your agent", using the image from `hosting/Dockerfile`. Import `Sandbox` from `@vercel/sandbox`, create a sandbox with port 8000, and run the entrypoint detached:

```javascript
import { Sandbox } from "@vercel/sandbox";
const sbx = await Sandbox.create({ image: "research-agent", ports: [8000] });
await sbx.runCommand({ cmd: "./hosting/entrypoint.sh", args: ["serve"], detached: true });
```

The result is a URL for the agent. Sessions need a mount at `/data` to persist.